`diff` is the published source of the built-in Claude Code mod behind the `/diff` pane. You can read it at https://github.com/anthropics/claude-code/tree/main/mods/diff, in the `mods` directory of the Claude Code repository. The pane has buttons bound to keyboard actions, and the mod handles scrolling itself. A mod is a plugin of event handlers (hooks) that runs inside Claude Code and can draw in its interface; `diff` is a complete plugin with its hooks module and tests.